**Question: Are Claude's refusals and fallback limited to Anthropic's own API? Part of our stack goes through AWS and part through Google Cloud.**

They aren't limited to it. Refusals (declined requests returned as normal responses) and fallback (retrying on another model) have stable support on these platforms:

- Claude API
- Amazon Bedrock
- Amazon Bedrock (bedrock-runtime)
- Claude Platform on AWS
- Claude Models on Google Cloud (Anthropic managed)
- Claude Models on Google Cloud (Google managed)
- Microsoft Foundry

Both your AWS and Google Cloud paths need refusal handling. The stable label doesn't extend to every retry method, though. Server-side fallback, where the API retries inside one request, and client-side fallback, a single setting on the SDK client, are both still in beta.